**Claude fetched a report from a website. Should the agent open it next?**

Not on its own. Suppose Claude clicks a link and the browser saves a report to disk. Leave its contents out of the conversation and don't execute it; a person makes that call first. Check the agent's remaining tools as well: if a file tool or a shell can reach the folder where the report landed, take that access away. Both precautions apply to the download directory of the browser toolset, a beta feature of the Anthropic Python and TypeScript SDKs that lets Claude operate a web browser.